Thirty days forward, then 14 days back if nothing upcoming turns up: that is the calendar window for finding a board or committee meeting to minute. The backward look exists because minutes are often drafted after the meeting has happened. Events are matched on keywords such as "Board Meeting", "Board of Directors", "Special Committee", "Governance Committee", "Nom/Gov", "Nominating", "Comp Committee", "Compensation Committee" and "Audit Committee", and the search runs only with an authorized calendar connector. It is the first step of the board-minutes skill in Anthropic's corporate-legal plugin.